"Just put `as any` on it," a colleague suggests when the TypeScript compiler rejects a new agent setting in a climbing-gear shop's catalog checker. The setting is this block, which enables dynamic workflows (runs that the agent writes and spreads over many agents) in Claude Managed Agents, a beta feature:

```typescript
multiagent: { type: "multiagent_20261001", workflows: { type: "enabled" } },
```

The installed Claude SDK predates the feature and has no types for it. Casting the block, casting the `workflow_run.*` events, or silencing the type checker is the wrong way to make an older release accept them.

The first move is upgrading to the release that adds dynamic workflows; a Python project would need 1.13.0 or later. If the team declines to upgrade, or no release has the types yet, the developer builds the request with cURL or `ant` and leaves a note to upgrade later.